**Q: I figured the `Bash` tool in the TypeScript Agent SDK acts like one long terminal session. So why does `cd` stick while my `export` disappears?**

It doesn't behave like a single continuous terminal. The working directory persists between commands, and that includes commands run in later turns of a multi-turn session. Shell state, such as exported environment variables, does not persist.

Suppose one call runs `cd packages/api && export MODE=test`. The next call can start in `packages/api`, but `MODE` is gone. Put the export in the same command that needs it, for example `export MODE=test && npm test`.

Directory persistence has a caveat too: there are limits on which directory changes carry over, so don't assume that every `cd` survives to the next command.